"Server, agent, done" is the whole infrastructure plan for a florist network's card-message suggester. The team has never run SPIRE, the open-source reference implementation of the SPIFFE identity standard, and assumes that the standard install gives Anthropic somewhere to look up signing keys.

The plan lacks a third component. For Workload Identity Federation with the Claude API in `discovery` mode, where Anthropic reads an OIDC discovery document from a public HTTPS URL, that document is served by the SPIRE OIDC Discovery Provider, which a default SPIRE install does not include.

A first-time setup therefore runs in this order:

1. Deploy SPIRE Server and SPIRE Agent, following the SPIRE quickstart.
2. Add the OIDC Discovery Provider as a separate service alongside SPIRE Server.
3. Make the provider publicly reachable over HTTPS.

`discovery`-mode federation depends on the provider being both deployed and publicly reachable.